Allium's Claude marketplace listing gives three example requests for its blockchain data connector: "Compare DEX volume across chains this month," "Show this wallet's holdings and P&L," and "Chart ETH's price over the last 90 days." In these examples, DEX stands for decentralized exchange and P&L for profit and loss. They show the kinds of questions a user can ask in Claude with Allium.